A university lab's IT developer wrote a tool that signs a researcher out of Claude Enterprise after a laptop theft and closes the ticket on success. The researcher mentions she was signing in to Claude Code at about the same moment.

A follow-up step belongs after the Admin API request `POST /v1/organizations/users/{user_id}/sign_out` (in beta). Look in the audit log export or the Activity Feed for a sign-in later than the first request. Send the request again after 5 minutes if one appears, or if the person was signing in to an app such as Claude Code. The second condition applies here.

The repeat also ends any session she has started since, so the tool should tell her beforehand. When the request can't be sent, the alternative is the **Sign out everywhere** action on the Members page of claude.ai organization settings.